**Quick one: what are the basic properties of AI that the Claude Academy capabilities course is built on?**

Claude Academy's AI Capabilities and Limitations course names four core properties of generative AI:

- Next Token Prediction
- knowledge
- working memory
- steerability

The list is about generative AI specifically, which is what the course means when it says "AI". These four are the machine side of a larger picture. The human side is the AI Fluency Framework (the 4Ds), which describes the competencies people bring to working with AI, and those competencies respond to the four properties.